Without usage data, how often would Claude API requests hit the prompt cache? Setting the average request gap beside the cache's time to live (TTL) is tempting, but it ignores how bursty the traffic is. Two estimates do better, and the application's records pick between them. When only total request volume is known, the estimate is the Poisson-arrival approximation. When each request's timestamp was logged, the estimate comes from simulating a TTL walk.